**Rollout Memo: Adding CMS Coverage to Our Claude Organization**

**What we are adding.** CMS Coverage is a connector that lets Claude search Medicare Part B coverage policies, including National Coverage Determinations (NCDs, nationwide) and Local Coverage Determinations (LCDs, regional). Part A inpatient coverage and Part D formularies are excluded.

**Who adds it.** On a Claude Team or Enterprise plan, an organization Owner goes to Admin settings > Connectors, clicks "Browse connectors", clicks "CMS Coverage" and then clicks "Add to your team". Connecting carries agreement to any third-party license agreements that govern the data.

**How each group can use it**

- *Physicians and other providers* can verify coverage and medical necessity requirements before a procedure or an equipment prescription, which helps avoid claim denials.
- *Prior authorization specialists* can research the criteria and documentation standards behind an authorization request.
- *Coders and billers* can pull billing articles for CPT/HCPCS codes, ICD-10 diagnosis codes, modifiers and required documentation. A sample prompt is "What are the covered ICD-10 codes for diabetes self-management training?"
- *Compliance officers and administrators* can follow new NCDs, LCD updates and proposed LCDs by asking, for instance, "What Medicare coverage policies have changed in the last 30 days?"
- *Durable medical equipment suppliers* can look up LCDs by geographic region for wheelchairs, oxygen systems and CPAP devices.
- *Policy researchers* can compare regional LCD variations and track national coverage decisions.
- *Medical affairs and market access teams* can research coverage landscapes for devices, procedures and treatments.
- *Clinical trial investigators* can verify Medicare coverage of the procedures and services in their research protocols.